**Q: How do I find out where a particular Claude Code hook should be edited? I've always just been sent to settings.json.**

Open `/hooks` and go to that hook's detail screen. Claude Code 2.1.281 improved the screen so that it says what kind of hook you are looking at and where to change it. Earlier versions always pointed at settings.json there. The same release also reworded three notices in `/hooks`: the hooks-disabled, safe mode and managed-hooks-only notices each now say what is happening in one plain sentence.